# Design note: one Claude Desktop configuration for devices on different releases

A managed configuration often reaches Claude Desktop devices that have not all updated. Four changes from October 2026 state what older releases do, which shapes how the configuration should be written.

**Helper scripts should handle an empty argument list.** Version 3.6556.1 (2026-10-22) let an entry in `managedMcpServers`, the key for managed MCP servers, pass arguments to its helper script: `envHelperArgs` for local entries, and `headersHelperArgs` for remote and web search entries. Older releases ignore those lists and run the helper with no arguments. The same release began supplying the entry's `name` to its helpers, including `oauth.clientSecretHelper`, in `CLAUDE_CODE_MCP_SERVER_NAME`.

**An entry's own settings still matter.** Version 4.29.0 (2026-10-27) added `platformOverrides` for a per-system command, arguments, environment or helper on local, remote and web search entries. Older releases use the entry's own settings on every device. On releases that read the overrides, one mistake under any system drops the server everywhere.

**The update host can differ.** With `bootstrapUrl` on `config.claude.com` and `bootstrapEnabled` not off, v3.6556.1 made update checks go to `releases.claude.com` no matter how `updateViaUpdatesHost` is set. Older releases do so only when that key is on.

**An unset `desktopHome` splits the fleet.** Releases before v4.29.0 were unchanged, but v4.29.0 opened Unified Claude at the next launch from November 10, 2026, 12:00 PM PT by the device's clock. With Cowork on, the key read as `standard`, where `chatTabEnabled` and `chatAdvancedFileAnalysisEnabled` do nothing. A Cowork-on deployment kept its view if it set `chatSessionRetentionDays` without a matching number in `coworkSessionRetentionDays`. Version 4.4212.0 (2026-10-29) then applied `standard` even where `coworkTabEnabled` is `false`, and v4.16336.0 (2026-11-03) applied it even where `chatSessionRetentionDays` is set.